**How much cache is lost when a reminder stops rendering?**

Take four entries in a Claude API request: user turn A with a cache breakpoint, a one-turn system reminder, assistant turn B, and a new user message C. Appending C clears the reminder, so the model no longer receives its text. The breakpoint on A still matches, as would one placed anywhere before A. With the breakpoint on A, assistant turn B alone gets reprocessed. This is the caching behavior of a turn-scoped system message, which sets `clear_at` to `"next_user_message"` and is in beta under the header `mid-conversation-system-clear-at-2026-08-21`.